**`stop_reason` and `tool_use` blocks as the marks of a client tool call**

`stop_reason: "tool_use"`, together with at least one `tool_use` content block, identifies a Claude API response that calls a client tool, one your application runs. Responses that use a server tool look different. A `text` block may precede the call in the same response, as in this `claude-opus-5-6` example:

```json
{
  "id": "msg_01Aq9w938a90dw8q",
  "model": "claude-opus-5-6",
  "stop_reason": "tool_use",
  "role": "assistant",
  "content": [
    { "type": "text", "text": "I'll check the current weather in San Francisco for you." },
    {
      "type": "tool_use",
      "id": "toolu_01A09q90qw90lq917835lq9",
      "name": "get_weather",
      "input": { "location": "San Francisco, CA", "unit": "celsius" }
    }
  ]
}
```